**In PHP, how do I check that a Managed Agents event is an agent message? `Type::AGENT_MESSAGE` stopped existing after the upgrade for Claude API version 2026-10-21.**

Compare with the string itself:

```php
// Before
$event->type === Type::AGENT_MESSAGE->value;

// After
$event->type === 'agent.message';
```

Anthropic's PHP SDK for this API version removes enums that served a required property with only one possible value. `Anthropic\Beta\Sessions\Events\ManagedAgentsTextBlock\Type::TEXT` is another example. Nearly all were the `type` of a Managed Agents class under `Anthropic\Beta`. Each property is now a string whose default is that one value, as the `type` of `Anthropic\Messages\TextBlockParam` already was.

Don't strip every enum, though. An optional property, such as the `type` of `Anthropic\Beta\Environments\BetaPackages`, keeps its own.